**`elicitationPending` in `mcpdo`**

`elicitationPending` is what an `mcpdo` command returns when a Model Context Protocol (MCP) server asks a mid-call question (an elicitation) and the command runs from a script or agent, meaning with `--format json` or without a TTY. It comes with an `elicitationId`. The call stays parked on the background daemon that holds `mcpdo` connections, and any shell can answer it. `mcpdo` is an experimental client shipped in `@modelcontextprotocol/inspector`.

```bash
mcpdo elicitation/respond <elicitationId> approved:=true
```